# Decision guide: scheduling and watching work in Claude Code

Claude Code has separate built-in tools for running a prompt later, reacting to output as it arrives, and alerting you. The questions below point to the right one.

**Does the prompt belong to the session you have open?** Use session-scoped scheduled tasks. `CronCreate` schedules a prompt, recurring or one-shot, within the current session. `CronList` shows all of these tasks, and `CronDelete` cancels one by its ID.

**Should the task be a cloud scheduled task on claude.ai?** Use the `/schedule` command, which is backed by the `RemoteTrigger` tool. It creates, updates, runs and lists cloud scheduled tasks, which were formerly called routines. Check these conditions first:

- Your plan must be Pro, Max, Ultra, Team or Enterprise.
- On Claude Code v2.1.317 or later, creating, changing or running a task needs permission.
- Organization policies can remove the tool.
- It isn't available on Amazon Bedrock, Claude Platform on AWS, Google Cloud's Agent Platform or Microsoft Foundry.

**Is the trigger a line of output instead of a time?** `Monitor` fits this case. It runs a command in the background and passes every output line to Claude, which can then respond to log entries, file changes or polled status in the middle of the conversation. It can also open a WebSocket and handle each incoming message as an event.

**Do you want to be alerted?** `PushNotification` sends a desktop notification from a local session. It sends a phone push when you use Remote Control or a cloud session. In local sessions on Amazon Bedrock, Claude Platform on AWS, Google Cloud's Agent Platform or Microsoft Foundry, the tool is unavailable by default.